A user building a Contact Center or Virtual Agent flow on Zoom is routed to the Contact Center surface or the Virtual Agent surface. A user with a phone workflow is routed to the Phone surface instead. This routing is defined by choose-zoom-approach, a skill for choosing a Zoom architecture that belongs to the partner-built Zoom plugin in Anthropic's knowledge-work-plugins repository.